**Exercises with solutions: retiring and changing Claude Managed Agents environments**

An environment is the reusable container template that a Managed Agents session names when it is created. Try each exercise before reading its solution.

**Exercise 1.** Twelve sessions are running on an environment. You want no thirteenth session to use it, and you want the twelve to finish. Which request do you send?

*Solution.* `POST /v1/environments/{id}/archive`. Archiving turns the environment read-only: new sessions can no longer reference it, and the twelve carry on. Confirm the ID first, because archive is a terminal state.

**Exercise 2.** A colleague writes `archive` as an alias for `delete` in a helper library. Give two observable differences.

*Solution.* They use different requests: `DELETE /v1/environments/{id}` against `POST /v1/environments/{id}/archive`. They also have different results. Delete answers with 204, whereas archive keeps the environment around in read-only form, permanently, since the API has no unarchive operation.

**Exercise 3.** You send `POST /v1/environments/{id}` with a changed config while a session is mid-run. Does that session pick up the change?

*Solution.* No. An update reaches only new containers, and a session that already exists holds on to its original config.

**Exercise 4.** A script calls `GET /v1/environments` once, does not see the environment it meant to archive, and reports that it is gone. What did the author overlook?

*Solution.* Pagination. The list operation returns results in pages governed by `limit` and `page`, so the script has to walk the remaining pages before drawing that conclusion.